# Code review: fallback logic in a dual-era MCP stdio client

The change under review adds backward compatibility to a Model Context Protocol (MCP) client that uses the stdio transport, specification 2026-07-28. The client speaks modern versions (per-request metadata) and a legacy version (which needs the `initialize` handshake), and it probes with `server/discover` first. The code is pseudocode, and the helper names are the author's own, not part of an SDK.

```text
reply = send("server/discover")
if reply.error.code == -32601:
    run_initialize_handshake()
elif reply.is_error:
    abort()
```

**Comment 1 (blocking).** The fallback depends on one error code, and it MUST NOT. A legacy server that receives an unknown request before `initialize` reacts in an implementation-defined way. `-32601` is common, but so is `-32602`, and some servers send nothing. This code aborts on `-32602` and has no branch for a silent server.

**Comment 2 (blocking).** Add a timeout. No response within a reasonable time marks the server as legacy, exactly as an unrecognized error does, and both lead to the `initialize` handshake.

**Comment 3.** Do not fix this by falling back on every error. A recognized modern JSON-RPC error such as `UnsupportedProtocolVersionError` comes from a modern server that lacks the requested version. The client should take a version from that error's advertised `supported` list and not fall back to `initialize`.

Suggested structure:

```text
reply = send_with_timeout("server/discover")
if is_discover_result(reply):
    use_version(pick_mutual(supportedVersions))
elif is_recognized_modern_error(reply):
    use_version(pick_from(supported))   # no initialize
else:                                   # any other error, or timeout
    run_initialize_handshake()
```

The revised version tests positively for the two modern replies and treats everything left over as legacy, so no single code controls the fallback.